At a training lab, the computers run Office normally, but their web browsers are limited to a short list of approved sites. The instructor wants students to log in to the Claude pane in PowerPoint and asks IT whether the browser limits matter.

They matter. With Claude for Microsoft 365, an Office add-in in early access in Claude for Government, sign-in happens in the user's default web browser, not in the pane. Browsers on each device must reach three places: the agency's Claude for Government host, the Claude for Government sign-in service, and the agency's identity provider. The sign-in service is a separate host that the agency's Anthropic representative provides.

These are the same hosts that Claude Desktop sign-in needs, so IT can reuse that list if it exists and add all three hosts to the lab's approved sites.